Tired of copying transcripts out of one app and contact details out of another, an outbound team lead at a cybersecurity startup wants Claude to reach that information directly. Anthropic's sales plugin in the knowledge-work-plugins repository lists two categories of connectors, or links to outside tools, for this.

Call recorder connectors supply transcripts and call history. The examples are Gong, Fireflies, Zoom and Otter.ai. With one connected, a rep running `/sales:call-summary` can name a call instead of pasting its transcript.

Data enrichment connectors supply company and contact data. The examples are Clay, ZoomInfo, Apollo, Lusha and Crunchbase.

These names are examples. To check whether a particular tool is covered, she opens the plugin's CONNECTORS.md file, which lists every included server and other options.